**Q: I need to branch on why a customer-billed Claude request was refused. String-match the error message?**

There's a dedicated field for this. With Linked billing (beta), a request billed to a linked customer that `/v1/messages` refuses carries its code in `error.details.error_code`. The codes include these:

- `user_profile_billing_not_authorized` can appear in the roughly 10 seconds that a new connection may need after the code exchange. Send the request again once they pass.
- `user_profile_not_billable` can mean the customer's organization can't be billed, for example because it has no billing set up.
- `linked_organization_spend_limit_reached` means the customer's cap for your app or their organization's monthly spend limit was reached, or no credit on their account can pay.

Other codes exist, so include a default branch. A refusal never shifts the charge to you.